Covering a whole block of addresses takes just one entry when you write it in CIDR notation, for example `203.0.113.0/24` for IPv4 or `2001:db8::/32` for IPv6. Breadth is capped: `/32` is the broadest IPv6 prefix permitted and `/8` the broadest for IPv4. A lone host goes in as a plain address like `203.0.113.5`. Ranges and single addresses together can number up to 1,000. Those are the entry limits of the IP allowlist (beta) in Claude Platform and Claude Enterprise organizations.